The `ant` install script, available for Linux, WSL and macOS, downloads the latest release of the Anthropic CLI unless told otherwise. Running it a second time upgrades an existing installation. A specific version is chosen by changing the end of the command, with `X.Y.Z` standing for the version number:

```sh
# latest release, or upgrade
curl -fsSL https://platform.claude.com/install/ant.sh | sh

# pinned version
curl -fsSL https://platform.claude.com/install/ant.sh | sh -s X.Y.Z
```